**Q: I'm new to tracing in Claude Code. After detailed beta tracing became active, where do my logs and traces actually get sent? Still through the normal exporters?**

They take a different route. While detailed beta tracing is active, Claude Code sends both logs and traces to the address in `BETA_TRACING_ENDPOINT`, bypassing the logs and traces exporters. So if logs seem to have moved, look at that variable first, and note that it covers logs as well as traces despite its name.

On a machine with managed settings, the value you set may not survive. Claude Code v2.1.251 or later removes a developer-set `BETA_TRACING_ENDPOINT` when a managed setting, such as a generic endpoint or an `otelHeadersHelper`, determines the destination of logs or traces.